After a manager asked for more detail, a help-desk software vendor changed its ticket-routing agent to write a full report for every case. The bill climbed, and most agents on the floor still read only the recommended category.

The answer format is the place to look, because long answers are paid for in output tokens. Anthropic tested this on a 20-issue triage job on Claude Sonnet 5 with prompt caching on. One instruction asked for a memo with six headed sections: problem summary, evidence, duplicate check, recommended label, next steps and confidence. It also said "Be thorough and explicit."

That memo consumed six times the output tokens of a two-line answer, and its cost was 2.8 times that of a one-line answer, averaged over three runs per instruction. The vendor can return the routing prompt to a one- or two-line ending and request memos only for tickets that need them.